**Empty `default_source_urls` on a `ccr_agent_updated` entry in the Compliance API. Were all the repos removed?**

An empty list doesn't prove that by itself. `default_source_urls` holds a Claude Code agent's default repository URLs and is populated only when the update changed them, so an unrelated edit leaves it unpopulated too. The empty value means every default repository was removed when two more conditions both hold: "default_source_urls" is named in `updated_fields`, and `omitted_source_url_count` equals 0. A full removal returned by `GET /v1/compliance/activities` has these values (other fields not shown):

```json
{
  "type": "ccr_agent_updated",
  "updated_fields": ["default_source_urls"],
  "default_source_urls": [],
  "omitted_source_url_count": 0
}
```